Every night a script on Tobias's lab server runs Claude Code with `-p`, the flag for non-interactive mode, to tidy analysis notebooks. Claude hands the slow parts to subagents in the background, and Tobias wants the run to wait longer than ten minutes for them.

`CLAUDE_CODE_PRINT_BG_WAIT_CEILING_MS` controls that wait in Claude Code v2.1.182 or later. It is the ceiling, in milliseconds, on idle waiting for background work such as subagents and workflows after the final turn of a `-p` run. The default is `600000`, or 10 minutes. The ceiling counts idle time, which starts over each time Claude takes a turn to handle a background result.

For a 30-minute ceiling, Tobias exports this before the script launches `claude`:

```bash
export CLAUDE_CODE_PRINT_BG_WAIT_CEILING_MS="1800000"
```

A value of `0` makes Claude Code wait indefinitely.